**Questions and answers about Claude for Apple Watch**

*What is it?*
It is Claude on an Apple Watch. Anthropic's announcement describes it in one line: "Talk with Claude from your wrist."

*What can I do with it?*
Anthropic names two things, starting a new voice conversation and approving actions. The example it offers is a person out walking who asks Claude what to make for dinner.

*Do I need a paid plan?*
No. The Free plan is on the list, alongside Pro, Max, Ultra, Team, and Enterprise, which Anthropic sums up as all plans. There is an exception at the organization level: some organizations can't use it, including those that have enabled HIPAA.

*Is an iPhone involved?*
Yes. Anthropic's instructions for getting started are to update Claude on the iPhone and then open Claude on the watch while the iPhone is nearby.

*I updated my iPhone app, but my watch doesn't show Claude. What now?*
Go to the Watch app on the iPhone. Claude can be installed onto the watch from there when it doesn't appear.